`opentelemetry-instrument` is the wrapper that launches the entry point in the container of Anthropic's archived riv2025-long-horizon-coding-agent-demo. The Dockerfile CMD first copies the prompts and the scaffold template (a pre-configured React and Vite starter) to the workspace, and then runs:

```
opentelemetry-instrument python bedrock_entrypoint.py
```

The onboarding guide calls the wrapper critical. Without it, AWS Distro for OpenTelemetry (ADOT) does not capture Python `logging` output, and no CloudWatch logs appear.